A developer at an investing newsletter wants Claude to quote live prices from her own function. So far she has been scanning replies for phrases like "look up AAPL."

The Claude API's `tools` parameter defines tools the model may use. For a client tool such as her `get_stock_price`, the model may return a `tool_use` content block:

```json
{"type": "tool_use", "id": "toolu_01D7FLrfh4GYq7yT1ULFeyMV", "name": "get_stock_price", "input": {"ticker": "^GSPC"}}
```

She runs the function with that input and can optionally return the result in a later `user` message:

```json
{"type": "tool_result", "tool_use_id": "toolu_01D7FLrfh4GYq7yT1ULFeyMV", "content": "259.75 USD"}
```

Server tools, such as the web search tool, are a separate type, and each has its own behavior. The `tool_choice` parameter controls how tools are used: the model can use a specific tool, use any available tool, decide by itself, or use no tools at all.